**Teammate messaging and automatic message delivery**

Teammate messaging is one way that members of a Claude Code agent team share information. A message is addressed to one specific teammate by name. Delivery is automatic: when a teammate sends a message, it goes to the recipient. To reach everyone on the team, send one message per recipient. Agent teams, where a lead session coordinates several Claude Code instances, are experimental and require `CLAUDE_CODE_EXPERIMENTAL_AGENT_TEAMS=1`.